Omar's last interview summary for a logistics dashboard had thirty bullet points, paraphrased what drivers said, and stopped without telling anyone what to do next. His stakeholders skimmed it and asked which driver had actually complained.

Three choices in an interview synthesis prompt for Claude Cowork address those three faults:

- **A number range.** Asking for five to seven themes forces real clustering instead of a laundry list.
- **Attributed evidence.** Asking for verbatim quotes attributed by participant ID keeps the evidence in the participant's own words.
- **Open questions at the end.** The doc then tells the team what to study next.

In the recommended prompt, these appear as "Cluster the observations into 5-7 themes", "support each with 2-3 verbatim quotes attributed to participant ID" and "end with the open questions the team still needs to answer." Omar can use that wording as is.